**`max_tokens` and thinking tokens**

`max_tokens` in a Messages API request has to be high enough for Claude's whole response. On models where thinking is always on, such as Claude Opus 5.6 and Claude Sonnet 5.6, or on by default, such as Claude Sonnet 5.5 and Claude Haiku 5.5, thinking tokens also count toward `max_tokens`. The value therefore needs room for the thinking as well as the visible text, even when the answer is a single letter.